**Strict sizing for one image, relaxed for another**

One Claude Messages request can hold an interface screenshot whose pixel positions matter and a logo that loses nothing by shrinking. Strictness on the first does not carry over to the second, since the API evaluates each image block separately. Below, the screenshot is rejected if oversized, while the logo omits the field and gets the default, `"downsize"`. The per-image control is `oversized_image` inside `transformations`.

```json
[
  {
    "type": "image",
    "source": { "type": "base64", "media_type": "image/png", "data": "..." },
    "transformations": { "oversized_image": "error" }
  },
  {
    "type": "image",
    "source": { "type": "base64", "media_type": "image/png", "data": "..." }
  }
]
```